**An endpoint shows `disabled`, but nobody turned it off**

Finding `state` set to `disabled` on an organization webhook endpoint (Claude API, beta) that no teammate touched points to automatic disabling by Anthropic. Look for one of three causes: your server answered with a redirect (`3xx`), the URL resolved to an IP address that isn't public, or deliveries failed persistently. The `disabled_reason` field says why. You weren't warned because Anthropic sends no notice for a disabled endpoint, a dropped event, or an event skipped while the endpoint is off.